**Marking Claude API calls as one conversation in C# traces**

When several Claude API requests belong to the same conversation, their OpenTelemetry tracing can share an ID such as `"conv_42"`. With the Anthropic C# SDK, derive a client that carries the ID from your existing `AnthropicClient`, and use the derived one for that conversation's calls.

```csharp
var conversation = client.WithOptions(options => options with
{
    OpenTelemetryRequest = new() { ConversationId = "conv_42" },
});

// parameters holds the message request.
await conversation.Messages.Create(parameters);
```

`WithOptions` performs the derivation, and the ID is stored in `ConversationId` under `OpenTelemetryRequest`.